Svetlana is moving a property-management chat bot to production. Each tenant's conversation progress must be saved, and she wants one call that works whether or not a row for that person exists yet.

The production state example in the Team Chat samples reference of the Zoom plugin for Claude wraps a `user_state` table in two async methods:

```javascript
const userState = {
  async get(userId) {
    return await db.query('SELECT * FROM user_state WHERE user_id = $1', [userId]);
  },
  async set(userId, state) {
    return await db.query('INSERT INTO user_state (user_id, state) VALUES ($1, $2) ON CONFLICT (user_id) DO UPDATE SET state = $2', [userId, state]);
  }
};
```

`get(userId)` reads the user's row. `set(userId, state)` is an upsert, meaning an insert that turns into an update: a new user gets a row, and on a `user_id` conflict the existing row's `state` is overwritten. Svetlana needs no separate existence check.